A serverless developer has put her per-user config handler for the Claude Office add-in behind API Gateway. She needs to know how to answer the permission check that the browser sends before the real request.

That check is the CORS `OPTIONS` preflight, which a browser sends before any request with custom headers. Behind API Gateway or Cloud Functions it must be configured as well as the handler's own response headers. For `bootstrap_url`, Anthropic's claude-for-msft-365-install bootstrap guide recommends this preflight response:

```
Access-Control-Allow-Origin:  https://pivot.claude.ai
Access-Control-Allow-Methods: GET
Access-Control-Allow-Headers: Authorization, X-Claude-User-Agent, *
```

The guide describes the `*` for request headers as safe here, because security comes from the Entra token rather than header filtering. It also keeps preflights working if the add-in adds headers in future. `Allow-Origin` should stay pinned to `https://pivot.claude.ai`.